An application might send short requests to `claude-haiku-5-5` and longer ones to `claude-sonnet-5-6`, and its developers will want both kinds in their observability platform. Neither model has to be swapped out for that. Each request can be recorded as spans, the individual steps of a trace such as a model request or a tool use, whichever Claude model handles it. The capability is OpenTelemetry tracing, which is available on every model. Only the platform needs checking, because Managed Agents tracing is listed on three platforms and Messages API tracing on seven.